**Style guide for reporting a Claude cost migration**

These conventions cover write-ups of an eval-driven search across cells, where a cell is one Claude model at one effort level.

**Scores from one pass.** Write "passed the floor" or "failed the floor". Avoid ranking cells on one pass each, since sampling alone can move a score by several points. A recorded small-set example swung about 8 points, ±6 across repeats. For single runs, report telemetry instead of small score deltas: realized thinking tokens, output tokens and tool rounds per case.

**Cache state.** Say whether each cell was warmed. If it was not, annotate the reading as cache-cold. Cells cannot be relied on to share cache, because the cache is per-model and top-level effort shapes the rendered prompt. Readers should know that production comes in below walk cost by the cache rate.

**Accounting.** Name the billing basis beside every cost. An eval harness keeps its own ledger, which may count cache reads and writes differently from the Claude API, where billing uses exact token counts from the cache breakpoints. In one measured migration, the harness ledger showed -43% against the old-model baseline, and re-pricing both arms the way the API bills cached tokens gave about -40%. Check the ledger's cache pricing before publishing an absolute cost.

**Comparisons.** Prefer a ratio between two cells on the same basis to an absolute figure, because the ratio is more robust.

**The ceiling.** State whether it was measured. A cost walk never runs the expensive corner, so an early pass says nothing about the top tier at high effort. If one declared quality-reference cell was run (the top-right cell, or the above-grid frontier tier at low effort), list it apart from the cost walk. If a tight budget led you to skip it, say so.